Picking up an old conversation on a new computer involves a confirmation in every chat that came over in your Claude Desktop zip file. You simply send a message, and on the first one in that chat Claude asks you to confirm before going on. This is part of the optional move between computers in Claude for Government, available if your organization allows it. The option that lets you carry on is Trust and resume.